A team starting a fresh cost-reporting integration for its Claude Enterprise organization should build on the Usage and Cost Analytics API, specifically `GET /v1/organizations/analytics/cost`. The per-user cost endpoint that such a team might find first, `GET /v1/organizations/analytics/user_cost_report` (Get Per-User Cost), is one of the legacy Claude Enterprise usage and cost reports, so it is not the recommended starting point for new work. Existing code that calls it can be moved over by following Anthropic's migration guide for those reports.